To keep every sandbox within its signed ceiling (the most network access a kind of agent may ever hold), the openshell-policy reference for Claude Managed Agents proves the policy at several moments. Before a new sandbox's starting policy is written, it must be proved inside the ceiling, which is the work of `agentpolicy prepare`. After creation, and again at every reuse or restart, the policy as reported by the OpenShell gateway is proved too, and replacement follows when a reused sandbox has stopped fitting. That second check is `agentpolicy verify-sandbox`, and `dispatcher/hook.sh` runs both commands.